After a long meeting with a retired couple, a client service associate is holding two pages of rough notes. Several promises were made in the room, and she cannot tell at a glance who agreed to do what. Past commitments have slipped before they ever reached the firm's client records.

Capturing follow-ups is one of the uses Orion lists for the Orion plugin for Claude, which connects Claude to Orion Connect for portfolio accounting and to Redtail, Orion's CRM. The associate gives Claude her meeting notes, and they are turned into a clean summary. That summary clearly identifies three things: the action items, the owner of each, and the next steps. Orion says the point is that "nothing is lost between the conversation and the CRM."